Detaching a file from a Claude Managed Agents session involves two IDs: the session resource ID (prefixed `sesrsc_`) and the session ID. In Go, the resource ID comes right after the context, while the session ID is set in the params struct. A developer who copies the shape of the `Add` or `List` resource calls, where `session.ID` is the positional argument, would put the wrong ID first. The Anthropic Go SDK's beta method for detaching is `Sessions.Resources.Delete`:

```go
_, err = client.Beta.Sessions.Resources.Delete(ctx, resource.ID,
    anthropic.BetaSessionResourceDeleteParams{SessionID: session.ID})
```